**Q: Our SDK host approves Claude Code's shell commands and sometimes edits them on the way through. Does the edited command still run in the sandbox?**

Yes, if the original was checked as sandboxed. Claude Code 2.1.326 (November 16, 2026) changed this for both kinds of approver that rewrite a command while approving it: a permission hook and an SDK host. When the command that Claude first proposed was checked as a sandboxed command, the rewritten version stays in the sandbox.

An approver that needs the rewritten command to leave the sandbox can add this:

```
dangerouslyDisableSandbox: true
```

Without that addition, rewriting such a command during approval leaves it sandboxed.